For a newsroom's archive-research assistant, an engineer wants a weekly count of how many lookups came from Claude's scripts and how many Claude requested itself. Her current method guesses from the order of blocks in each response.

No guessing is needed on the Claude API. Every `tool_use` block includes a `caller` field that says how the tool was called. A traditional direct call looks like this:

```json
"caller": { "type": "direct" }
```

With programmatic tool calling, where a supported model such as `claude-opus-5-6` writes code that invokes tools inside a code execution container, the block shows this instead:

```json
"caller": {
  "type": "code_execution_20260120",
  "tool_id": "srvtoolu_abc123"
}
```

Tallying by `caller.type` gives her the two numbers. Programmatic calls need the code execution tool at version `code_execution_20260120` or later, and their type reads `code_execution_20260120` whichever version the request declared.